**Q: Odd one. My coworker's Claude Code moves files through our connector fine. Mine moves nothing and prints no error. I do keep `DO_NOT_TRACK` in my shell profile, but that can't matter, right?**

It does matter. Claude Code doesn't transfer connector files in a session where `DISABLE_TELEMETRY`, `DO_NOT_TRACK`, or `CLAUDE_CODE_DISABLE_NONESSENTIAL_TRAFFIC` is set, and the symptom is what you describe: no file moves and Claude shows no error. Any one of them is enough, so unset all three before you start the session:

```bash
unset DISABLE_TELEMETRY DO_NOT_TRACK CLAUDE_CODE_DISABLE_NONESSENTIAL_TRAFFIC
```

If uploads and downloads still don't happen, check other silent causes, such as running in print mode (`claude -p`) or being signed in to another organization.